**With the pdf-viewer plugin, my understanding is that reopening the same PDF midway through a session is a mistake, because later edits would land somewhere the user can't see. Is that right?**

Yes. The view-pdf skill in Anthropic's anthropics/knowledge-work-plugins repository tells Claude to call `display_pdf`, the tool that opens a PDF in the interactive viewer, once per document. That call returns a `viewUUID`, and Claude is to pass it to every `interact` call, which is how all follow-up actions are made. A second `display_pdf` call creates a separate viewer with a new UUID. Any `interact` calls sent with that new UUID won't reach the viewer that the user is looking at.